Every few minutes, another AWS sign-in tab pops up in Hannah's browser. She is a backend engineer using Claude Code on Amazon Bedrock, she authenticates with AWS SSO (single sign-on), and she has been closing the tabs by hand all morning.

The tabs come from `awsAuthRefresh`, a Claude Code setting that is re-run when a request finds the AWS credentials still expired. The fix has two parts. First, Hannah removes the `awsAuthRefresh` setting from her Claude Code settings file. Second, she signs in herself from the shell before she starts Claude Code, substituting the name of her own AWS profile:

```bash
aws sso login --profile=your-profile-name
claude
```

The order matters: the `aws sso login` command runs first, and Claude Code starts afterward. This loop can occur when a corporate VPN or a TLS inspection proxy interrupts the SSO browser flow.